A legal-tech firm drafts long contracts through a tool call and runs the same service on several clouds. Its developer wants the contract text to appear while Claude is still writing it and wonders which clouds allow that.

The setting is `eager_input_streaming: true` on the tool definition, which stops the API from buffering each tool-input parameter before streaming it. It is available for all models on the Claude API, Claude Platform on AWS, Claude Models on Google Cloud (Anthropic managed), Amazon Bedrock, Vertex AI, and Microsoft Foundry.

One exception needs a fallback. Older Amazon Bedrock deployments (Opus 4.5 / 4.6, Sonnet 4.0 / 4.5, Haiku 4.5) have returned a 400 on the field. If the firm's deployment does so, the field should be dropped there. Where the field stays on, the parameter can arrive cut off or malformed, so the client validates the input before running the tool.